`MEETING_STATUS_FAILED` is the status that marks an unsuccessful meeting join in the Zoom Meeting SDK on Windows. The Zoom plugin's troubleshooting guide, kept in the anthropics/knowledge-work-plugins repository on GitHub, lists two symptoms for this problem. One is the `onMeetingStatusChanged()` callback firing with `MEETING_STATUS_FAILED`. The other is the message "Join meeting failed: [error code]", where the bracketed part stands for one of the meeting error codes that the guide tabulates with a meaning and a solution.